# Worked Example: A Blocked Concatenation

Suppose a protocol writer using the clinical-trial-protocol skill from the healthcare plugin in anthropics/healthcare asks for the final protocol before Step 4 has finished. Step 5 of the skill tells Claude to read `waypoints/02_protocol_metadata.json` first. Because `step_4_status` is not "completed", the prescribed response is this error, followed by an exit:

```
Error: Step 4 must be completed before concatenation.
Phase 4 status: [current status]

Please complete Step 4 to generate final protocol sections (9-12).
```

A missing section file leads to a different error, which begins "Error: Required protocol section files not found." and asks the user to ensure that Steps 2, 3 and 4 are completed. That path also ends in an exit.

The writer finishes Step 4 and tries again. With the status set and all three files present, the skill's assembly command can run:

```bash
cat waypoints/02_protocol_foundation.md waypoints/03_protocol_intervention.md waypoints/04_protocol_operations.md > waypoints/protocol_complete.md
```

Next come checks that the output exists and that its size and line count show everything was included. The skill expects roughly 5,000-15,000 lines and roughly 500KB-2MB for a file with all 12 sections.

Since `02_protocol_foundation.md` is first in the command, the merged document opens with its content. The writer should see 1 Statement of Compliance, then 2 Protocol Summary, 3 Introduction and Study Rationale, 4 Study Objectives and Endpoints, 5 Study Design and 6 Study Population, before the material from Steps 3 and 4 begins.